Rahul, a contractor on an engineering firm's support agent, logs the first message he receives when Claude calls a tool. The tool's name is there, but the arguments are blank, and he starts drafting a bug report.

The blank arguments are the normal shape of a streamed tool call on the Messages API. The first event, `content_block_start`, holds a `content_block` with four things: the type `tool_use`, the call's `id`, the tool's `name` and an empty `input`.

```text
{"type": "content_block_start", "index": 0,
 "content_block": {"type": "tool_use", "id": "toolu_01",
                   "name": "lookup_project_status", "input": {}}}
```

The input follows in pieces through `content_block_delta` events. Rahul can use the opening event for the name, which is enough to tell the user what is happening. For the complete call, his Python code can use `stream.get_final_message()` when the stream ends.